**The "Showing fewer prompt suggestions" notice**

`Showing fewer prompt suggestions · use one to bring them back` is a Claude Code notice about prompt suggestions, the next prompts it proposes after Claude responds. It means that you left many suggestions in a row unused, so Claude Code is now offering them less often. Two actions return them to the usual frequency: using a suggestion, or setting the `CLAUDE_CODE_ENABLE_PROMPT_SUGGESTION` environment variable to `true`.